**Q: We're doing a routine swap of the key on our Claude Code self-hosted Agent Proxy. Should I revoke the old one first so there's never two valid keys?**

No, a planned replacement goes in the other order. Put the new Agent Proxy key in place, run the proxy's health check, `claude self-hosted-agent-proxy doctor`, and confirm that its `API:` line passes. Only then revoke the old key.

Revoking first belongs to a different situation. If the key may have leaked, follow the leaked-key response, which begins by revoking the key. That order has a cost: until the new key is in place, requests through the proxy can fail and runners can exit.